For months, a security administrator has been posting her thoughts about agents and pasted API keys on a personal blog, and nobody who shapes the Model Context Protocol (MCP) seems to see them. She wants a seat where the topic is actually worked on.

Joining an MCP Working Group (WG) or Interest Group (IG) is the route that fits. She has two places to begin: the Working and Interest Groups page in the MCP documentation, and the MCP community channels. Her subject matches the roadmap priority area called Agent Identity and Enterprise-Ready Security. According to the roadmap last updated on 2026-11-16, the Agent Identity WG was forming during that roadmap period, and, like every priority area, this one had room for more contributors. The Core Maintainers named for the area can be reached on Discord.